**Q: I'm the only admin for our Claude Enterprise org. I assumed getting cost controls in place takes a team and a multi-week rollout. Is that what Anthropic recommends?**

No. In its webinar "Controlling Cost and Maximizing Value: Guidance for Enterprise Admins," Anthropic presents a lightweight Claude Enterprise setup that it says one admin can turn on the same day, to keep spend visible and within the limits you set. The setup has five parts:

- model defaults
- spend limits and threshold alerts
- per-teammate spend visibility
- natural language cost answers from Analytics Chat
- usage and cost reporting through the Analytics API

The "one admin, same day" description is Anthropic's own claim about this setup.